**Checking sending statistics and email logs in Mailtrap**

Sending statistics and email logs are both within reach of an AI assistant that uses the Mailtrap plugin from the Claude marketplace. The plugin is a Model Context Protocol (MCP) server, and it handles these with three tools. Email logs are listed with `list-email-logs`, a log message is fetched with `get-email-log-message`, and the statistics come from `get-sending-stats`.